An analyst at a freight broker opens the desktop Claude app on a newly locked-down office network, and it never connects to the company's model provider. The network engineer, Wen, confirms that the provider's address is allowed through the firewall and is puzzled.

The company configures Claude Desktop on third-party (3P) from the Enterprise Admin Console, the browser-based editor on claude.ai, and that adds a step before the provider connection. At every launch the app downloads its configuration from `api.anthropic.com`, and it can't connect to the organization's inference provider until that download succeeds. A reachable provider is therefore not enough. Wen should check whether the analyst's laptop can reach `api.anthropic.com` from the new network. Because the download repeats at every launch, a one-time exception on setup day wouldn't cover later launches.